Grant applications in a nonprofit's writing tool are built in two stages within one conversation: a Claude Opus model outlines the argument, then Claude Sonnet 5.6 drafts the sections. The developer wants the drafting stage to see the reasoning behind the outline, and is choosing between Claude Opus 5.5 and Claude Opus 5.6 for stage one.

The choice decides whether that reasoning arrives. When a conversation moves to Claude Sonnet 5.6, reasoning carries over only from Claude Opus 5.5 or earlier, Claude Sonnet 5.5 or earlier, and Claude Haiku 5.5 or earlier. Claude Opus 5.6 falls outside that list.

With Claude Opus 5.5 outlining, its thinking blocks, which hold the reasoning, carry over to Claude Sonnet 5.6. With Claude Opus 5.6 outlining, the API drops those blocks and doesn't bill for them. Either way, the tool should send the full history at the handoff.